`not_ready` is an answer that the readiness check of a self-hosted Claude Managed Agents server can give. The answer contains individual checks, each with a state, and the one whose state is `failed` points to the problem. Two checks to look for are `upstream`, which fails when the Claude API rejects the Claude API key, and `database`, which fails on a rejected login or a broken open connection.